Halfway through a mobile backend feature, Kofi needs to call a library he has never used. He opens six browser tabs, skims reference pages, and hunts for a working snippet he can adapt. Each detour pulls him away from the code in his terminal.

Claude Code can do that lookup for him. Among the tools of this terminal-based coding assistant is web access, which it can use to search documentation, fetch code examples and more. Kofi runs `claude` and writes something like "look up the docs for this library and find an example of the call I need." The research happens in the conversation he already has open. Claude Code also reads and edits files in his project, so he can follow up by asking it to apply what it found to his own code.